A teacher who mentions a cool-down, MLRs, "Stronger and Clearer Each Time", a launch-explore-discuss structure or an IM unit or lesson is giving a signal that the class uses Illustrative Mathematics (IM). So is one who writes "IM", "IM 360" or the full curriculum name, or who uploads an IM teacher guide. Once such use is confirmed, the teacher plan should adopt IM's discourse language and structures for the whole job. Anthropic's `k12-lesson-differentiation` skill calls this status IM-confirmed, and its `references/math.md` file tells Claude to make the check first.